**Q: How do I let people see roughly what their usage costs in Claude Desktop on 3P?**

Turn on `inferenceModelPricingEnabled`, a boolean managed-configuration key shown as "Show estimated cost" and available since version 1.37937.0. Claude Desktop on 3P (third-party) then displays an estimated cost in USD on the Usage page.

```json
{"inferenceModelPricingEnabled": true}
```

The estimate uses Anthropic list price unless you adjust it. Two keys do that: `inferenceModelPricingMultiplier` scales every estimated cost, and `inferenceModelPricing` sets per-model rates. Both are ignored while `inferenceModelPricingEnabled` is off, so setting either one alone has no effect. A `modelPricing` in Claude Code's managed settings takes priority over all three keys.